# Decision guide: where to set Claude Code's plugin keys

Two settings keys roll out Claude Code plugins. `extraKnownMarketplaces` registers a marketplace, which is a catalog of plugins, and `enabledPlugins` names the plugins to use from it. Where you place them depends on who should receive them and what kind of session they run.

**Does the whole fleet need the plugins?** Use managed settings, the administrator's policy delivered as server-managed settings, an MDM policy or a managed settings file. Interactive terminal sessions apply both keys at session start on every machine that receives the settings. `-p` and CI runs also apply them at session start, with the installs running in the background.

**Do only one repository's contributors need them?** Put both keys in that repository's `.claude/settings.json`. The two keys then behave differently:

| Key in the repository file | Interactive terminal | `-p` and CI |
| :- | :- | :- |
| `enabledPlugins` | Applied at session start | Applied |
| `extraKnownMarketplaces` | Applied after the folder is trusted | Trusted folders only |

In a folder that the contributor hasn't trusted, Claude Code skips the `extraKnownMarketplaces` entries and says nothing.

**Will people use cloud sessions in an Anthropic-hosted environment?** Choose server-managed settings, because they are the only managed source that reaches such a session. The session waits for those settings to arrive before it installs plugins. MDM policies and managed settings files remain on the user's machine, so plugin keys delivered that way have no effect there.

**Are you shipping a bundle of plugins with dependencies?** Name the bundle plugin in `enabledPlugins`.